**How to set a compaction threshold and resume after a pause in Python**

This procedure uses threshold compaction, the beta Claude Messages API feature that replaces older context with a summary held in a `compaction` block. The examples use the Python SDK and Claude Opus 5.6.

*Step 1: state the threshold.* Pass a `trigger` in the edit. The value here is also the default. You may choose another number of input tokens, down to a minimum of 50,000, but the trigger type must stay `input_tokens`.

```python
client = anthropic.Anthropic()
messages = [{"role": "user", "content": "Help me build a website"}]
response = client.beta.messages.create(
    betas=["compact-2026-01-12"],
    model="claude-opus-5-6",
    max_tokens=16000,
    messages=messages,
    context_management={
        "edits": [
            {
                "type": "compact_20260112",
                "trigger": {"type": "input_tokens", "value": 150000},
            }
        ]
    },
)
```

*Step 2: decide whether to pause.* Adding `"pause_after_compaction": True` to the same edit makes the API stop once the summary is generated. It returns a message whose stop reason is `compaction` and whose content is nothing but the compaction block.

*Step 3: resume.* Test the stop reason, append the returned content as an assistant turn, and send the request again with the plain edit.

```python
if response.stop_reason == "compaction":
    messages.append({"role": "assistant", "content": response.content})
    response = client.beta.messages.create(
        betas=["compact-2026-01-12"],
        model="claude-opus-5-6",
        max_tokens=16000,
        messages=messages,
        context_management={"edits": [{"type": "compact_20260112"}]},
    )
```

This check covers the ordinary pause only. When safeguards block the summary, the stop reason is `refusal`, and the `if` statement does not fire. A handler that must notice every pause should search `response.content` for the `compaction` block. A pause can also arrive with that block's `content` set to `None`, in which case the original messages have to be kept.